**Questions and answers: does a Claude Fable 5.1 agent need to be told to keep going?**

*Does the model need step-by-step methodology for a long job?*
Usually it does not. Claude Fable 5.1 can carry very long tasks with little direction about method, particularly when the goal is well defined. On complex asynchronous work, where nobody is reading along, the weak point is the end of the turn, and a prompt nudge to finish before stopping helps.

*What does stopping too soon look like?*
It takes two forms. The model sometimes announces an action and hands the turn back without performing it ("Next, I'll …"), or it requests approval for something the original request already included ("Shall I apply this?"). Work resumes only after someone types "continue" or "go ahead."

*Is that always a defect?*
No. In pair programming and other human-in-the-loop products, those pauses fit the way people work. In an unattended job they leave the model's long-horizon capability partly unused.

*What goes in the system prompt to reduce it?*
Two blocks of text go in together. An autonomy block tells Claude Fable 5.1 to skip permission questions about work already requested and to perform the next steps it has named. A second block, headed "Delivering work," makes the user's request the scope of the deliverable. When the prompt has to stay short, the autonomy block by itself preserves most of the benefit.

*Can the product still require approval for certain steps?*
Yes. The autonomy block begins by telling the model that the user is not watching in real time, and a sentence listing the required confirmations goes right after that opening.

*Is there a side effect?*
The autonomy block can make Claude Fable 5.1 less inclined to ask about an ambiguous request. Test it on representative tasks to see whether that trade-off is acceptable.